**I'm fairly new to Claude Code and I keep approving the same harmless commands over and over. Can it work out a list of safe ones for me?**

Claude Code 2.1.111 added a skill for this, called `/less-permission-prompts`. It scans your transcripts for common read-only tool calls, covering both Bash commands and MCP tool calls. From those it proposes an allowlist, meaning a list of permitted calls, for `.claude/settings.json`. The proposed list is prioritized.

```
/less-permission-prompts
```